**Why @Claude says a workspace isn't set up for Claude Tag**

When a mention of @Claude or a message to it in Slack brings back a reply that the workspace isn't set up for Claude Tag, the cause is that no organization has connected that workspace to Claude Tag. Claude Tag is the admin-configured product, on Team and Enterprise plans, that puts Claude in Slack. The older arrangement, where individuals linked their personal Claude accounts to talk with @Claude, was the per-user Claude in Slack app, and it has been retired.